The maintainer of an agent framework embeds Anthropic Sandbox Runtime (srt) and copies the filesystem rules into his own object. His code reports that nothing is hidden from reading whenever `denyOnly` is empty, yet a user's exact-path rule is hiding a file.

Entries marked `"literal": true` travel in separate fields. `getFsReadConfig()` and `getFsWriteConfig()` carry them in `literalDenyOnly`, `literalAllowWithinDeny`, `literalAllowOnly` and `literalDenyWithinAllow`, each of which may be absent when it has no entries. An empty `denyOnly` no longer means that nothing is read-denied, and no compile error points this out.

He should hand those objects on whole instead of rebuilding them from `denyOnly` and `allowOnly`. To get every path the command may write, he uses:

```ts
writeRootsOf(getFsWriteConfig())
```